`browser_toolset_20260801` enables the browser use tool when it appears as the `type` of one entry in the `tools` array of a Claude Messages API request. The entry carries no `name`. In the Python SDK, a request to `claude-opus-5-6` looks like this:

```python
client = anthropic.Anthropic()

response = client.messages.create(
    model="claude-opus-5-6",
    max_tokens=2048,
    tools=[{"type": "browser_toolset_20260801"}],
    messages=[
        {
            "role": "user",
            "content": "Open example.com/docs and tell me how to get started.",
        }
    ],
)
print(response)
```